# Cross-language reference: what counts as "the credential" in Python, TypeScript, and C#

Teams that call the Claude API from several languages meet one shared rule at API version `2026-10-21`: an API key and an authentication token travel in the same header, `Authorization`, so each SDK client holds one credential. Earlier releases (Python v1, TypeScript v0, C# v12) sent both when a client had both, each in its own header.

| SDK release | The credential is one of |
|---|---|
| Python `anthropic` v2 | `api_key`, `auth_token`, `credentials`, `config`, `profile` |
| TypeScript `@anthropic-ai/sdk` v1 | `apiKey`, `authToken`, `credentials`, `config`, `profile` |
| C# `Anthropic` v13 | `ApiKey`, `AuthToken`, `ClientOptions.Credentials` |

The exception for passing too many differs by language. Python v2 raises `ValueError` for two or more in the constructor, or in one `copy()` or `with_options()` call, and it ignores `None` when counting. Python v1 raised `TypeError`, and only for two of `credentials`, `config`, and `profile`, so an `except TypeError` written for v1 will miss the v2 error. Python's platform clients keep their own rules: `AnthropicAWS` accepts `auth_token` beside `api_key` with no error and sends the key.

TypeScript v1 throws a `TypeError` for two or more in `new Anthropic()` or in one `withOptions()` call, where `null` and `undefined` do not count. A line such as `new Anthropic({ apiKey, credentials })` sent the key and ignored `credentials` in v0. Write `new Anthropic({ credentials })` to authenticate with `credentials`.

Once exactly one credential is passed in code, the Python v2 and TypeScript v1 clients use it alone and search neither the environment nor the disk for another. Python already behaved this way in v1.